Copy that starts from a daily annoyance and then presents the product as the fix appeared in a Claude Cookbook sample run: "Tired of lukewarm coffee by mid-morning...?" Brief bold-headed paragraphs then covered keeping drinks at temperature, surviving daily wear, ease of use and money saved, while eco-friendly points were woven through them. The worker LLM that wrote this had been assigned the subtask type benefit-practical by the orchestrator LLM, in the Python orchestrator-workers tutorial published December 19, 2024.